**The inject-then-delete reminder pattern**

Inject-then-delete is the habit of adding a per-turn reminder to one Claude API request and removing it on the next. It breaks prompt caching, because the deletion changes message content that the earlier request had cached. A cache-preserving alternative appends the reminder as a text block after the `tool_result` blocks in the user message and never deletes it, so earlier copies stay in the transcript. This form works without the `mid-conversation-system-clear-at-2026-08-21` beta.

```json
{"type": "text", "text": "<reminder>"}
```